Some kinds of misuse of a highly capable model cannot be spotted in any single request and show up only across many of them. Detecting them takes a stored window of usage data for the safeguards to operate on. That is why Anthropic applies window-based safeguards, instead of relying only on per-request ones, to the Claude models it designates as Covered Models, a group that includes Claude Fable 5.2 and Claude Mythos 5.2.